**SEP-2596 compared with the Kubernetes deprecation policy**

SEP-2596, the Model Context Protocol's feature deprecation policy created on 2026-04-17, sets a single twelve-month minimum deprecation period for all Active features. It contrasts this with the Kubernetes deprecation policy, which sorts features into alpha, beta and GA tiers and gives less mature ones shorter windows. SEP-2596 observes that tiers of this kind would have allowed MCP's JSON-RPC batching reversal without a year-long deprecation. Batching was added in revision `2025-03-26` and removed in `2025-06-18`, a single release later.